Building a disk path from text that someone else picked is the thing to avoid when a C# client stores files from a Claude Managed Agents session (beta). Either the agent or whoever uploaded the file decided its name. The path therefore comes from the file's identifier, as in `File.Create(Path.Combine(outDir.FullName, file.ID))`, where `outDir` is the destination folder. To let a reader match those identifiers to recognizable names, log both values on one line with `Console.WriteLine($"{file.ID} {file.Filename}")`. In short, `file.ID` is for the path and `file.Filename` is for display.